**The full-page form for a local scheduled task in Claude Code Desktop**

"New local routine" or "New local scheduled task" is the title of the full-page form that Claude Code Desktop opens when starting a new task brings up a **Local** / **Cloud** menu and you select **Local**. It has four fields. **Name** must be unique across your tasks. **Description** is text you enter. **Instructions** holds what Claude should do, and the same box is where you select the permission mode, model and folder. **Schedule** sets when the task runs. Hovering over an unavailable **Create** button shows what is missing. Local scheduled tasks require Claude Desktop 1.1.5368 or later.